**Replacing text matching on failures**

Devon's Go worker decides whether to retry or alert by searching failure text for phrases. The checks are brittle, and he wants named values to compare against.

Version 2.6.0 of the Anthropic Go SDK (2026-11-04) supplied them. It added `ErrorCode` constants, and it added `Message`, `ErrorCode` and `Details` on `Error`. Devon can compare an error's `ErrorCode` with the constants to choose a branch, log `Message`, and look at `Details` for more. The release also added error details types and new error type values, so any code of his that switches on error types is worth a review.

A second item in 2.6.0 helps his admin script: list workspaces gained an `ids` filter, so he can request the specific workspaces he wants. If he is upgrading from 1.x, he crosses 2.0.0 (2026-10-21), whose new API version was a breaking change.